**Q: Want every Confluence page labeled `howto`. I put the label's name in `/api/v2/labels/{id}/pages`, yes?**

No, that path takes the numeric label ID. The confluence-api skill in Anthropic's claude-tag-plugins repository documents `GET /api/v2/labels`, which lists all labels and takes a `prefix` param of `global`, `my` or `team`. With a label's numeric ID, these endpoints return the content that carries it:

```
GET /api/v2/labels/{id}/pages
GET /api/v2/labels/{id}/blogposts
GET /api/v2/labels/{id}/attachments
```

The reverse lookup starts from the item. A page, blog post, space or attachment has its own `/labels` endpoint that returns the labels on it, such as `GET /api/v2/pages/{id}/labels`.